For web research at the lowest cost that still gains from multiple agents, give a cheap model the web tools and nothing broader, and give a frontier model no tools at all. The frontier agent's configuration needs just a `multiagent` block that names the cheap worker, which lets it delegate. In Managed Agents, this minimal arrangement of one toolless orchestrator and one web-scoped worker type is the two-model team.